**From a response header back to API keys**

*Inherited an old service. I know the workspace ID its Claude API responses return. Can I see which keys are tied to that workspace?*

Compare the ID with key records in the Admin API. Each Developer API key there has a `scope` field, and for a key scoped to a workspace, `scope` carries that workspace's ID. It is the same `wrkspc_` value you read from the `anthropic-workspace-id` response header, so a match means the key is scoped to the workspace your request ran in. This includes keys scoped to the default workspace.

Developer API keys can also be scoped to the whole organization, in which case each request picks its workspace with a workspace ID header. The Admin API itself needs organization-level credentials, such as a Console Admin API key; keys scoped to a single workspace don't work.